One request can lead to several steps of work in Claude Managed Agents (beta). In a sample session, a coding agent on `claude-opus-5-6` is told once to save the first 20 Fibonacci numbers to `fibonacci.txt`. Without a second user message, it writes a Python script, executes that script in its sandbox, and confirms that the file holds the numbers 0 through 4181 of the sequence. The stream reports three tool calls for these steps, in order: `write`, `bash` and `bash`.